**Putting a UUID with slashes into a Zoom meetings URL**

Some Zoom meeting UUIDs, such as `/xyzAbC123==`, begin with `/`, and others contain `//`. Wrong UUID encoding is one cause of a 404 "Meeting not found." response from the Zoom REST API. For these two UUID shapes, the Zoom plugin's common-errors reference (in Anthropic's knowledge-work-plugins repository) gives double-encoding as the fix before requesting `https://api.zoom.us/v2/meetings/${encoded}`:

```javascript
const encoded = encodeURIComponent(encodeURIComponent(uuid));
fetch(`https://api.zoom.us/v2/meetings/${encoded}`, { headers });
```